**Q: I've wired up a lot of connectors. What tools does the Helena by Enrich Labs one expose, and what comes back in a reply?**

The Claude marketplace listing for Helena by Enrich Labs shows a single tool, `send_turn`. The connector links Claude to Helena, an autonomous AI marketing agent, and the listing says that each reply returns four things:

- the final answer
- relevant links
- the actions and tools used
- a `sessionId`

The `sessionId` is the value used to continue the conversation with Helena. Because the actions and tools used are part of every reply, you get a record of what the agent did along with its answer.